Running the setup component twice with identical arguments does not produce a new tunnel token. In a programmatic-access Docker Compose deployment of MCP tunnels on Claude Platform (research preview), the setup binary rejects a rotation unless a version integer has changed, such as `1` becoming `2`. Later setup runs should see the new integer too, so it belongs in `docker-compose.yaml` and not on the command line. The `setup` service argument to edit is `--token-version`, as in `--token-version=2`.